A developer has inherited responsibility for his team's `.agent` files. He expects to write new ones, find the ones that already exist, set up starting structures, ship them, check that they work and improve them over time. He wonders whether one plugin for Claude covers that whole span or only a single step.

The ADLC plugin in the Claude marketplace on claude.com addresses that span. ADLC is short for Agentforce Agent Development Life Cycle, and its listing describes its purpose as "author, discover, scaffold, deploy, test, and optimize .agent files." That is six activities, all applied to the same kind of file, and each one matches an item on his list. He can find the plugin at https://claude.com/marketplace/plugins/adlc and compare those six verbs against the work he has planned.